**Claude Tag Bundle domain endpoints**

The domain endpoints of the Claude Tag API (beta, Claude Enterprise organizations only) manage a Bundle's domain entries, each of which allows or blocks matching requests. All five paths follow this base URL:

```
https://api.anthropic.com/v1/organizations/claude_tag/bundles/{bundle_id}
```

- `POST /domains` adds an entry and returns it.
- `GET /domains` returns the Bundle's entries as a paginated list.
- `GET /domains/{domain_id}` returns a single entry.
- `POST /domains/{domain_id}` updates an entry and returns it.
- `DELETE /domains/{domain_id}` deletes an entry and returns its ID in `bundle_domain_id`.